**Checking my understanding: for the Claude Enterprise Plugins API, viewing plugins and changing them take different permissions on the key?**

Yes. An Enterprise Admin API key used with the Plugins API has two relevant permissions. `read:plugins` is the one for viewing plugins. `write:plugins` is the one for making changes, and it covers three actions: publishing, setting versions, and changing access. In practice, a tool that only views your organization's plugins needs `read:plugins`, while a release pipeline that publishes a new version or changes which version members get needs `write:plugins`. The organization's primary owner creates the key in Organization settings > API.